Local Claude Code sessions, run in the CLI or in Claude Desktop's Code tab, can fall under an executed Anthropic Business Associate Agreement (BAA) when several things are true. The user works with a Claude for Enterprise account, and the organization has HIPAA enabled. The organization also has the unified HIPAA configuration applied, or else the earlier configuration for Claude Code (local mode) and Cowork (local mode). Anthropic calls this route to BAA coverage the HIPAA configuration.